**Describing one skill to Claude**

To describe a PDF form-filling skill to Claude, an MCP server sends the address of its `SKILL.md` as `uri`, the file's header fields as a `frontmatter` object, and its files as a `resources` array. The address must be written identically wherever it is used, since Claude matches it as an exact string. In this sample the digest's 64 hex digits are shortened to dots:

```json
{"uri": "skill://pdf/SKILL.md", "frontmatter": {"name": "pdf", "description": "Fill PDF forms"}, "resources": [{"uri": "skill://pdf/SKILL.md", "digest": "sha256:...", "size": 89}]}
```

An object like this is one entry of the `skills/list` result.